**Don't use `https://*.claudemcpcontent.com` in `frame-ancestors`**

`https://*.claudemcpcontent.com` is a wildcard over the domain that holds the sandbox hosts serving MCP App views in Claude. A website that lists it in the `frame-ancestors` directive of its `Content-Security-Policy` header can be framed by the MCP Apps of other connectors. List only your connector's exact sandbox host, next to `https://claude.ai`. In this example, substitute your own host:

```text
Content-Security-Policy: frame-ancestors https://c3d80a4ed901ee05b21755a88273b4a4.claudemcpcontent.com https://claude.ai
```